On her first day at a design agency, Priya tries to add Claude to her browser, but the sign-in never completes. Her agency has a Team plan, so she expected it to work right away.

For a Claude in Chrome extension that won't install or sign in, these are the checks:

- Verify that the account has an active paid subscription: Pro, Max, Ultra, Team, or Enterprise.
- On Team or Enterprise plans, ask an admin to confirm that the extension is enabled for the organization.
- Clear the browser's cache and cookies for claude.ai.
- Sign out of the Claude account and sign back in.

Because Priya is on a Team plan, the admin check applies to her. Someone on Pro, Max, or Ultra would skip that item and go through the other three.